**Scan first, new plugin version afterward**

Holding back a plugin update until its content scan became possible on Claude Platform on January 7, 2027. Nothing was taken from the member during the hold: their current plugin version stayed with them. The ability was announced for one kind of update, the kind that comes through Git to a plugin that a member owns, described as Git-synced updates to member-owned plugins.